Priya's Go service uses the session tool runner from the Anthropic Go SDK (anthropic-sdk-go) to carry out tool calls for several session threads. One slow call holds up all the others, and she is about to wrap the runner in her own goroutine pool.

The queueing she sees is the default: calls run one at a time. Version 2.17.0 of the SDK, released on 2026-12-01, added a `MaxConcurrentCalls` setting to both the session tool runner and the environment worker. With a value above 1, the calls of different session threads run concurrently, and a negative value does the same with no limit. Upgrading alone changes nothing, because the default stayed serial, so Priya has to set the value herself, for example to 4. The concurrency that the release described is between different session threads.